An engineer inherits a warehouse inventory assistant built on the Claude API. The previous owner left a spreadsheet of guessed throughput numbers and a note reading "monthly max, not sure." She wants the real values before planning for the holiday season.

Two pages in the Claude Console replace the spreadsheet. The Rate limits page, at `platform.claude.com/spending/rate-limits`, shows the organization's usage tier (the level that defines its limits) and its current limits. The Spend limits page, at `platform.claude.com/spending/spend-limits`, shows the monthly spend cap, which is the most the organization can spend on the API in a calendar month. That second page is also where she can set the organization's own spend limit.

One condition affects the tier label: on Claude Platform on AWS and Claude Models on Google Cloud (Anthropic managed), the Console displays Custom tier for every organization.